A finance manager must sign off on price corrections to her company's token swaps, and she wants to read each proposed change before anything is written. Her colleague, a developer, wants to inspect the arithmetic itself.

Both are served by the scripts in `tres-asc845-swap-reprice-skill`, part of the TRES Finance plugin for Claude Code. The orchestrator, `orchestrate_reprice.py`, prints a preview to stdout and writes two files. The first, `reprice_plan.json`, is the full plan with per-transaction adjustments, which is what the manager reviews. The second, `reprice_mutations.json`, holds ready-to-execute variables for the `setManualFiatValue` mutation, which runs only after the user confirms.

The developer should open `scripts/reprice_swaps.py`. It contains the canonical implementation of the repricing logic, and it can be run directly for lower-level repricing without orchestration; its flags are found in that file.